A computer science student is finishing a mobile app for a class project. He owns one phone and an aging laptop. He needs to see the app running on both iPhone and Android, and later he needs a release version, but his own hardware is not up to either job.

According to its Claude marketplace listing, the Expo connector gives an agent on-demand cloud compute. That compute comes in two kinds. For testing, there are iOS simulators and Android emulators, which are software stand-ins for real phones. For shipping, there are build machines that produce release builds.

Because these resources are in the cloud and available on demand, the testing devices and the build machines do not have to be the student's own. He connects Expo through the "Add to Claude" option on the listing.